**I administer our workspace. Am I right that the Ambiguous plugin for Claude includes admin tools as well as everyday ones?**

You are. The Ambiguous plugin's tool list in the Claude marketplace contains tools prefixed with `admin_`, covering integrations, invites and mail suppression. Integrations are handled by `admin_integrations_list`, `admin_integration_update`, `admin_integration_delete` and `admin_integrations_slack_channels`. Three tools concern invites: `admin_invites_list`, `admin_invite_resend` and `admin_invite_delete`. Mail suppression has `admin_mail_suppression_create`. Note the spelling when you look these up, because the update, delete and resend tools use the singular forms `integration` and `invite`, while the list tools and the Slack channels tool use the plurals `integrations` and `invites`.